After a rejected request, a developer might wonder which of Claude's Slack settings were saved. None were. A request carrying both `enabled` and `instructions`, for instance, stores neither when one of the two is refused. Channels and workspaces follow this same rule in the Claude Tag API (beta, Claude Enterprise organizations only), so an update is never applied in part.